**What happens to malformed tool input in a streamed PHP request?**

*Question:* Experienced with tool use, less so with streaming it. If Claude's streamed tool arguments turn out to be invalid JSON, what does the Anthropic PHP SDK give my inventory lookup function?

*Answer:* Empty input. `createStream` takes your tool definitions through `tools: $tools`, and `MessageAccumulator`, the class that assembles events into the final message, parses the streamed tool input for you. Input that isn't valid JSON comes back empty, so validate it before you run the tool.

```php
use Anthropic\Lib\Streaming\MessageAccumulator;

$stream = $client->messages->createStream(
    model: 'claude-opus-5-6',
    maxTokens: 64000,
    tools: $tools,
    messages: [['role' => 'user', 'content' => 'Check the stock level of item A-100']],
);

$accumulator = MessageAccumulator::forMessages();
foreach ($stream as $event) {
    $accumulator->accumulate($event);
}
```

Check `isComplete()`, call `message()`, then confirm the arguments your lookup needs are present. Named parameters require SDK v0.5.0+.